The `example-skill` template in Anthropic's claude-plugins-official repository defines Claude Code skills as "model-invoked capabilities that Claude autonomously uses based on task context." It sets them apart from two other kinds of extension. Commands are user-invoked, and agents are spawned by Claude. Skills, in the template's account, provide contextual guidance that Claude incorporates into its responses.